**Two `VideoProcessor` subclasses compared**

`VideoProcessor` is the class in the Zoom Video SDK for Web that a developer extends to alter video frames. The Video SDK Web reference in the partner-built Zoom plugin for Claude (anthropics/knowledge-work-plugins) gives two example subclasses. The basic one, `MyVideoProcessor`, adds text, and `FaceDetectionProcessor` outlines faces with help from face-api.js.

Both implement `processFrame(input, output)`, open with the same two lines and end by returning `true`:

```javascript
const ctx = output.getContext('2d');
ctx.drawImage(input, 0, 0);
```

They part ways after the original frame is drawn. The basic processor writes a text overlay:

```javascript
ctx.fillText('Live', 20, 40);
```

The face detection processor finds faces and then draws a bounding box for each detection:

```javascript
const detections = await faceapi.detectAllFaces(input);
detections.forEach(detection => {
  const box = detection.box;
  ctx.strokeRect(box.x, box.y, box.width, box.height);
});
```

| | `MyVideoProcessor` | `FaceDetectionProcessor` |
|---|---|---|
| Constructor shown | Takes `(port, options)` and calls `super(port, options)` | None shown |
| `processFrame()` | Not declared `async` | Declared `async` |
| Imported library | None | face-api.js |
| Drawing call | `ctx.fillText` | `ctx.strokeRect` |

Each example matches one of five use cases in the reference. The text example belongs under overlays, a category that covers text, logos and watermarks. The second belongs under face detection, described as bounding boxes and landmarks. The other three use cases are AR effects (glasses, hats, masks), beauty filters (skin smoothing, color correction) and real-time translation, which pairs OCR with a translation overlay.